At the start of a new season, a fantasy football commissioner tells the league assistant to "wipe everything or shelve it somewhere." The developer worries that one request could remove or relocate the folder holding all saved notes.

The assistant uses the Claude API's memory tool with `claude-sonnet-5-6`. Files live under `/memories`, and the app's handler executes each command. The tool description tells Claude that it cannot delete or rename `/memories` itself, and the handler should enforce the same rule by refusing both of these:

```json
{"command": "delete", "path": "/memories"}
```

```json
{"command": "rename", "old_path": "/memories", "new_path": "/memories/last_season"}
```

The field to check differs: `path` for `delete`, `old_path` for `rename`. To refuse, return a `tool_result` with `is_error` set to `true` and a message in `content`. Subdirectories such as `/memories/trades` can still be deleted or renamed normally.